A craft brewery writes its tasting notes with a cURL script built for Anthropic's Messages API. The owner's nephew is moving it to the brewery's Google Cloud project and wonders where the model name belongs now.

On Claude Models on Google Cloud (Google managed), which Google runs as part of Agent Platform, the endpoint URL names the model. The cURL body must omit `model`:

```json
{
  "anthropic_version": "vertex-2023-10-16",
  "max_tokens": 1024,
  "messages": [{"role": "user", "content": "Describe our smoked porter."}]
}
```

Switching to the Anthropic SDK reverses the chore. He passes `model` as usual, for example `model="claude-opus-5-6"` in the Python call `client.messages.create(...)` on an `AnthropicVertex` client, and the SDK moves that value into the URL. Calling Claude Opus 5.6 needs a project with data sharing turned on or zero data retention approved for that model; otherwise the response is a 403 error.